**Resume: messages and reminders in a paused project**

**Resume** ends the pause of a Cowork project and delivers any message that the user sent from the project's page. For any other message that Claude didn't get, the project tells the user so that it can be sent again. Until the user resends it, deletes it, or writes something else, reminders that Claude had already set for itself in that thread wait. A reminder that the user asked for waits a day. Pausing is possible when the organization deploys Claude Desktop with its own model provider and has turned on the project coordinator.